**Q: Claude told me it has no tool for entering a worktree. I'm sure Claude Code had one. Did it get dropped from the product?**

It still exists. Claude Code has two built-in worktree tools: `EnterWorktree`, which creates or switches into a git worktree, and `ExitWorktree`, which leaves a worktree session and returns to the original directory. Check whether this setting is on in your configuration:

```
permissions.blockWritesOutsideWorkingDirectories
```

Once it is turned on, Claude Code either removes both tools or refuses calls to them. That means you may see one of two symptoms: Claude reports that the tool is missing, or its call to the tool is refused. Both `EnterWorktree` and `ExitWorktree` are affected, not just the first.